**One setting for two very different jobs**

A customer-support platform uses Claude Sonnet 5 (`claude-sonnet-5`) for two tasks: sorting incoming tickets into queues and investigating tangled billing disputes. The developer has never configured how hard the model works, and asks what level both jobs run at.

Both run at `high`. The `effort` parameter steers the depth of adaptive thinking, the mode in which the model decides how much to think. For Claude Sonnet 5, `effort` defaults to `high` on the Claude API and also in Claude Code. A request that omits the parameter gets that default.

Anthropic's guidance is to choose a level for each workload. The developer should treat ticket sorting and dispute investigation as separate workloads and set `effort` for each. Setting it explicitly also matters for a later migration, because defaults differ by model: Claude Sonnet 5.6 defaults to `medium` on the Claude API.